A museum's IT developer wants Claude to see an exhibit-control desktop and know where the pointer is. Her VNC wrapper already produces PNG images and cursor positions, and she needs the right shapes to hand them over.

In the Claude Python SDK's computer toolset (beta), every driver method takes a `context` and a typed `input`. Input types come from `anthropic.types.beta`, while the context and result types come from `anthropic.tools.computer`. These methods go in her `BetaAbstractComputerToolset20260801` subclass, where `self.display` is her wrapper:

```python
def screenshot(
    self, context: BetaToolsetCallContext, input: BetaComputerScreenshotInput
) -> BetaScreenshotResult:
    data = self.display.png_base64()
    return BetaScreenshotResult(data=data, media_type="image/png")

def cursor_position(
    self, context: BetaToolsetCallContext, input: BetaComputerCursorPositionInput
) -> BetaComputerCursorPositionResult:
    x, y = self.display.cursor()
    return BetaComputerCursorPositionResult(x=x, y=y)
```

The `data` value is the PNG encoded as base64. Coordinates that Claude sends are pixel positions in that screenshot image.